**`values` in a Claude Code shader backdrop**

`values` carries numbers from a Claude Code mod into its shader, the GPU code that animates a backdrop in the Desktop app's Code tab (v2.1.326 or later). In the TypeScript shader file, the `values()` function declares up to eight numbers, each with its range. In the JavaScript hooks file, the `values` prop of the `Shader` element sets them. After the mod's state changes, call `$.ui.invalidate('ui.render')` so the new numbers are sent.

```typescript
// glow.ts
const { warm } = values({ warm: [0, 1] })
```

```javascript
// register.js, in the Shader element's props
values: { warm },

// register.js, after warm changes
$.ui.invalidate('ui.render')
```